**Clearing out old cloud sessions without killing a job**

Yuki, a graduate student, tidies her session list in Claude Code on the web every Friday. She has relied on a confirmation to tell her when a quiet-looking session still has work running behind it. This week she archived one with a long data conversion in progress, and no question appeared.

The Claude Code 2.1.340 release (December 8, 2026) changed archiving an idle cloud session in Claude Code on the web to usually skip the confirmation when background tasks are running. The warning attached to that change is that archiving can stop those tasks.

Yuki therefore can't count on the confirmation as a safeguard. Before archiving an idle cloud session, she checks whether it has background tasks that she still needs, and she waits for them to finish first.